**`/context` in Claude Code**

`/context [all]` visualizes current context usage in Claude Code as a colored grid. It shows optimization suggestions for context-heavy tools, memory bloat, and capacity warnings. When the conversation exceeds the context window, the output includes a warning that states how far over the limit you are and which command frees space. In fullscreen mode the per-item breakdown is collapsed to keep the grid visible, and passing `all` expands it.

```
/context all
```